**`disableBypassPermissionsMode` and `allowManagedPermissionRulesOnly`**

Both keys appear in Claude Code managed settings, the file administrators deploy as `managed-settings.json`, but at different levels. `disableBypassPermissionsMode` goes inside the `permissions` object, and the string value `"disable"` removes the bypass-permissions mode from every session. `allowManagedPermissionRulesOnly` is a top-level key, and `true` limits which permission rules from user, project and local settings apply.

```json
{
  "permissions": {
    "disableBypassPermissionsMode": "disable"
  },
  "allowManagedPermissionRulesOnly": true
}
```